**Break down caching costs for me**

*First time using prompt caching with Claude Opus 5.5. I don't get why there's more than one price.*

Writing to the cache and reading from it are billed separately, and writes come in two durations. With base input at $4 per million tokens (MTok), Claude Opus 5.5 charges:

- 5-minute cache write: $5 / MTok
- 1-hour cache write: $8 / MTok
- Cache read: $0.20 / MTok

Take a 100,000-token prompt. Plain input costs $0.40, a 5-minute write costs $0.50, a 1-hour write costs $0.80, and each read costs $0.02. There is also a size floor: the minimum cacheable prompt on Claude Opus 5.5 is 512 tokens. These figures are specific to this model.